Adding a second Claude Platform workspace to your terminal setup means adding a second saved login, since an interactive token covers one workspace at most. The Anthropic CLI (`ant`) calls these saved logins named profiles. You can choose the organization and workspace from a picker in the browser, which `ant auth login --profile <name>` opens after creating the profile if it is missing. To bypass the picker, name the workspace in the command:

```sh
ant auth login --profile <name> --workspace-id wrkspc_01...
```